**Q: The names pact-implementor and pact-maintainer sound similar to me. In the Swagger Contract Testing plugin, how do they differ?**

They do quite different work. Both are agents in Swagger Contract Testing, the Claude marketplace plugin for PactFlow and Pact contract testing. The pact-implementor agent builds a new Pact client library from scratch in any language, and it is meant for a language that doesn't have a Pact implementation yet. The pact-maintainer agent handles Pact ecosystem maintenance. Reasons to invoke it include auditing the health of a PactFlow workspace, fixing failing verifications, cleaning up stale branches or old versions, and updating consumer tests.